`ban` is a type of enforcement action on a Claude API user profile. It means Anthropic has stopped serving the end user where the ban applies and does not plan to serve them there again. Two of its fields are always `null`: `action`, because the end user cannot clear a ban, and `expires_at`, because a ban has no end date. The excerpt shows only those fields and the type.

```json
{ "type": "ban", "action": null, "expires_at": null }
```